A bridge engineer retired last month and was removed from the firm's Claude organization. His successor now wants the load-table add-on he built, and asks a developer whether it vanished with him.

Removing a member from a Claude Enterprise organization does not remove that member's plugins. They stay in the inventory under the member's `user_id`, and the Plugins API's `owner_user_id` filter on the plugin list (`GET /v1/organizations/plugins`) still finds them.

From there, the developer can read each plugin's details and download its files for the successor to review. Leftovers can be removed with `DELETE /v1/organizations/plugins/{plugin_id}`, provided the plugin's marketplace is `manual` rather than synchronized from Git.

Deleting the retiree's account is no substitute for that step. These plugins can stay in the inventory after the account is deleted, so the firm should not rely on that deletion to clear them.